Before a local referendum, a first-time voter opens Claude, half hoping it will simply steer him to the right choice so he can stop reading leaflets.

Anthropic does not intend AI to play that role. Its view is that AI should help people explore ideas and form their own opinions, not push them in a direction. An AI that argues more persuasively for one side, or refuses to engage with certain views, is not helping people think for themselves.

The voter gets more from Claude by using it for exploration: he can ask for the case in favor of the measure, then the case against it, and weigh them himself. If one case comes back noticeably more persuasive, or a view is brushed aside, that falls short of Anthropic's aim, and he can push back and ask for a more nuanced and balanced approach.